**Decision guide: wait, rerun, or ask the policy maintainer in Claude Approvals**

The title of the Claude Approvals check on a GitHub pull request points to one of a few responses. Use it to decide who acts next.

| If the title is | Then |
| :- | :- |
| **Waiting for Code Review**, **Waiting for repo/change_risk**, **Waiting for classifiers** | Wait for the result. |
| **A classifier had no result**, **A classifier has not run**, or a named form such as **repo/change_risk has not run** | Rerun the Claude Approvals check. |
| **Held by** plus a rule's purpose in quotes, or **Held by a policy rule** | Ask the policy maintainer what the rule in the check's summary needs, then push a fix. |
| **No rule applies to** plus a file's name in quotes, or **No rule applies to a changed file** | Ask the policy maintainer for a rule with no `if` that covers the file. Rerun the check once that rule merges. |
| **This change breaks a policy file**, **Default branch policy file cannot be used** | Fix the policy file. |
| A title that you don't recognize | Open the check's summary, which gives the cause and the next step. |

The **Held by** and **No rule applies** rows both begin with a question to the maintainer but end differently. For a held pull request, you push a fix to your change. For an uncovered file, a new rule has to merge first, and you then rerun the check.

The policy file is `.claude/approvals.yml`. Its maintainer can be found by checking who last changed that file on the default branch.